A pipeline might need lighter reasoning for simple lookups and deeper reasoning for hard analysis. With Claude Fable 5.2 or Claude Mythos 5.2, assigning each job a thinking token count isn't possible, because `thinking: {type: "enabled", budget_tokens: N}` fails with a 400 error. Adaptive thinking is permanently on for these two models, meaning the model works out for itself whether and how much to think. Depth is tuned by picking one of five levels, or by keeping the default of `high`, through the effort parameter.